A board-game café runs a rules assistant that sends Claude entire rulebooks. Hoping for snappier answers during busy evenings, the developer plans a speed test between the short-lived and the long-lived way of storing the text.

The test has little to find. Prompt caching on the Claude API offers a default 5-minute cache and an extra-cost 1-hour cache (`"ttl": "1h"` inside `cache_control`), and the two behave the same with respect to latency. Improved time-to-first-token, the wait before a reply begins, is generally seen for long documents such as these rulebooks. What differs is how long the entry lasts. If questions about a game come more often than every 5 minutes, the 5-minute cache keeps refreshing at no additional charge. The 1-hour cache is the one to pick when latency matters and a follow-up might arrive beyond 5 minutes.